**How do I bring up the second Compose project for an MCP tunnel change?**

*Config is edited. Claude Enterprise, single Docker Compose host, avoiding a gap. Just `up -d` everything under a new name?*

Not everything yet. First save the running project's name as `OLD` and a timestamped name for the second project as `NEW`, then start only the new proxy:

```bash
OLD=$(docker compose config | sed -n 's/^name: //p'); NEW=mcp-tunnel-$(date +%s)
docker compose -p "$NEW" up -d mcp-proxy && sleep 5 && docker compose -p "$NEW" logs mcp-proxy
```

The second line waits five seconds and prints the proxy's log. Go on to the tunnel client only if that log shows `mcp-proxy listening`. Run these commands in the install's deployment directory, and keep the same shell open, because later commands use both variables.